The Didit MCP server runs every action as the authenticated user, according to the Didit listing in the Claude marketplace. The listing adds that each action respects the roles and permissions that the user already has in Didit. This applies to all actions taken through the Model Context Protocol (MCP) server, which gives Claude access to Didit's identity and fraud stack.